# Decision guide: when to change system prompts and tools during a Claude Sonnet 5.6 migration

Some migration steps alter the system prompt or the tools. Timing matters because Claude Sonnet 5.6 requests go through a prefix check, which confirms that nothing before a returned thinking block has changed. The right timing depends on the model you are leaving.

**From Claude Sonnet 5.5 or Claude Haiku 5.5.** Apply the changes in new conversations. The check extends to thinking blocks that these two models produced. For a running conversation that needs an edit, or already contains one, choose one of two paths: finish it on the current model, or drop the failing blocks. These models might have accepted the edited requests, so past success is no evidence that the history passes.

**From Claude Sonnet 5, Sonnet 4.6, Sonnet 4.5, Sonnet 4 or Claude Haiku 4.5.** Make the changes as you switch. One exception applies: where a conversation already holds blocks from a model with preserved thinking, drop the failing blocks as well. None of these five models runs the check, so history-editing code that works on them can fail on Sonnet 5.6.

**Dropping blocks.** Send the `thinking-binding-controls-2026-08-01` beta header and use this Messages API thinking configuration until the conversation ends:

```json
{
  "type": "adaptive",
  "block_binding": { "prefix_mismatch_behavior": "drop_block" }
}
```

This setting is a stopgap, since dropping blocks can raise output tokens.

**Verifying either path.** Run tests on Sonnet 5.6 outside a batch. Batch items that fail the check return no error by default and may have their failing blocks dropped.